**Troubleshooting: a `tools/call` is rejected over `Mcp-Param-*` headers**

*Applies to:* Model Context Protocol (MCP) clients on the Streamable HTTP transport, as designed in SEP-2243 (created 2026-02-04, Final). The current specification takes precedence where it differs from this historical record.

**Symptom.** The server rejects a tool call because required `Mcp-Param-*` headers are missing or do not match the request body. These headers mirror tool parameters that the server marked with `x-mcp-header` in the tool's `inputSchema`.

**Check which schema the client used.** Headers MUST be built from the most recently obtained `inputSchema` for the tool. If the client has never obtained that schema, it SHOULD send the request with no `Mcp-Param-*` headers, and the server may then report them missing.

**Check the construction steps.** For each `tools/call` over HTTP, the client MUST do the following:

1. Extract the standard header values from the body, such as `method`, `params.name` and `params.uri`.
2. Append `Mcp-Method` and, if applicable, `Mcp-Name`.
3. Find the properties marked `x-mcp-header` in `inputSchema` and extract each parameter's value.
4. Encode the values.
5. Append a `Mcp-Param-{Name}: {Value}` header.

**Recover.** After a rejection for missing or mismatched `Mcp-Param-*` headers, the client SHOULD call `tools/list` to fetch the current `inputSchema`. It then retries the original request with the appropriate headers.

**Send headers from the first call.** A client MAY pre-load tool definitions by other means, for example from a previous session or from configuration. With a definition already loaded, it can emit `Mcp-Param-*` headers without calling `tools/list` first.